**Q: The flexible `to_json` tool has worked nicely in my experiments with Claude on Bedrock. Can I drop dedicated schemas entirely now?**

Keep them for some jobs. The `to_json` tool accepts any object and relies on the prompt to describe the structure, and its results are not quite as good as those of a dedicated JSON schema, meaning a detailed schema written for one extraction task. The Claude Academy course "Claude with Amazon Bedrock" advises sticking with dedicated schemas in three cases:

- critical production data extraction tasks
- complex nested data structures
- any time you need the highest possible accuracy from Claude

The flexible tool suits prototyping, simple extraction, and requirements that change often, which describes your experiments.